`distinct_dropped_blocks` gives the number of turns of reasoning that a conversation lost to the Claude API's preserved-thinking check. It belongs to the per-conversation summary produced by `drop_block_probe.py`, the script that replays captured requests with `drop_block`. The summary also contains `first_break_turn` and the patterns seen.

```text
python3 shared/preserved-thinking-migration/drop_block_probe.py captures/ --yes --json probe.json
```

The replay above is billed, and without `--yes` the script only prints its plan.